Priya runs a small online language school, and every Friday an assistant spends an hour copying the week's lesson videos out of Zoom by hand. Priya wants that copying to happen on its own once each class finishes.

The Zoom plugin in Anthropic's knowledge-work-plugins GitHub repository, found under partner-built/zoom-plugin, has a worked example for this job. It sits in the plugin's rest-api skill at `skills/rest-api/examples/recording-pipeline.md` and is titled "Recording Pipeline (Webhook -> Download -> Store)". Its stated goal is to "automatically ingest cloud recordings after meetings end." The title describes the shape of the design: a webhook, meaning a notification Zoom sends to your app, starts the process, the app downloads the recording files, and then it stores them. The Zoom plugin itself is a Claude plugin for planning, building and debugging Zoom integrations.